JWT-SVIDs, the identity tokens issued by Idira Secure Workload Access (SWA), are short-lived, so a workload using Workload Identity Federation for the Claude API needs a current one for later exchanges. The Anthropic SDK handles this by fetching the token again every time a new access token is required. In a setup built on a token provider function, that means calling the provider again. In a spiffe-helper setup, where the helper replaces the token before it expires, it means rereading the path in `ANTHROPIC_IDENTITY_TOKEN_FILE`.